**Which hosted-guide snippets need editing before they hit my server?**

*Self-hosted Claude Managed Agents. The hosted guides show SDK, CLI and cURL versions of their examples. Which ones run as written?*

SDK and `ant` CLI examples reach your server when you run them in the terminal where both variables are set. For the quickstart stack, run this from the directory that holds `.env`:

```bash
export ANTHROPIC_BASE_URL=http://127.0.0.1:8400
export ANTHROPIC_API_KEY=$(grep '^CMA_SERVER__API_KEY=' .env | cut -d= -f2)
```

The cURL examples are the ones to edit. They name `https://api.anthropic.com` in the URL, so swap that address for `$ANTHROPIC_BASE_URL` before you run one. That fixes where the request goes. A few features still need a server setting or a changed example, such as web tools or MCP servers.